A nightly job runs `claude -p` to tidy a documentation repository. Its owner, Farid, finds that commands he normally approves by hand at his desk are refused overnight, so the cleanup never finishes.

Nobody is there to say yes. In a Claude Code `-p` run outside `dontAsk` mode with no permission host (something that receives prompts, such as a `--permission-prompt-tool` or an Agent SDK `canUseTool` callback), nobody can answer a permission prompt. A call that would prompt is denied unless something approves it.

A `PermissionRequest` hook is one such approver. It runs when Claude Code would otherwise auto-deny a call that can't prompt. Farid's hook can read `tool_name` and `tool_input`, recognize the cleanup commands, and return a `decision` object with `behavior` set to `"allow"`. That allow can't approve what a deny rule refuses, unless a mod overrides the rule.